**We just turned on adaptive thinking. Does that rule out cache pre-warming?**

*I heard thinking and `max_tokens: 0` don't mix, so I was about to delete our warm-up step.*

Keep it. The setting that `max_tokens: 0` rejects is extended thinking, `thinking.type: "enabled"`. Adaptive-thinking traffic on the Claude API can be matched: give the warm-up the same `thinking` value and the same `effort` value as your real requests, since both are rendered into the prompt. A Python example, where `"high"` stands in for whatever your traffic sends:

```python
client.messages.create(
    model="claude-opus-5-6",
    max_tokens=0,
    thinking={"type": "adaptive"},
    output_config={"effort": "high"},
    system=[{
        "type": "text",
        "text": SYSTEM_PROMPT,
        "cache_control": {"type": "ephemeral"},
    }],
    messages=[{"role": "user", "content": "warmup"}],
)
```